# Worked example: a Max subscriber sees a credit error

Priya has a Max plan. She launches Claude Code, sends a prompt, and gets this reply:

```text
Credit balance too low · Add funds: https://platform.claude.com/settings/billing
```

**Step 1: list the possible causes.** This error, also worded `Credit balance is too low`, has two. A Console organization has used up its prepaid credits, or Claude Code is sending requests with a Console API key although the person meant to use a subscription. Priya meant to use her subscription, so she suspects the second.

**Step 2: see which credential is active.** The `/status` command shows the current credential and can be run at any time. It is equally useful for authentication errors, the group of errors in which Claude Code cannot prove to the API who you are. Priya runs it and looks at the `API key` row, which shows a key in use.

**Step 3: explain the result.** Months earlier she exported `ANTHROPIC_API_KEY` in her shell profile and approved it. An approved key in the environment routes requests through that key instead of the subscription.

**Step 4: remove the key.** She clears it from the current shell:

```bash
unset ANTHROPIC_API_KEY
```

She then deletes the export line from her shell profile and relaunches:

```bash
claude
```

**Step 5: sign in if needed.** Priya had not yet signed in with her subscription, so she runs `/login`.

The same procedure applies on Pro, Ultra, Team, and Enterprise plans.